**How Anthropic checks prompts and responses on Claude Platform**

Safety oversight on Claude Platform has two layers, and they differ in who looks at the data and what record they leave.

The first layer is automated safety monitoring. Anthropic's systems check prompts and responses for misuse in every workspace that uses Anthropic-managed storage or Enterprise Frontier Safeguards (EFS, the option that lets an organization bring its own storage and do its own review). Workspaces on Legacy ZDR (Zero Data Retention) are the exception, and monitoring does not run there. No person sees the content during this step, because the check is fully automated.

The second layer is Anthropic Human Review. A small, specialized team of approved reviewers at Anthropic examines what the automated monitoring finds, and only this team does so. New workspaces on Anthropic-managed storage start with Anthropic Human Review on. The reviewers can access an organization's data only while the setting is on.

Access Transparency is the feature that records viewing by people at Anthropic. Each time someone at Anthropic views the organization's data, and Access Transparency covers that access, the organization gets an `anthropic_access` event. Automated monitoring generates no such event, so the absence of events does not mean that monitoring skipped a workspace. Access Transparency also has boundaries: some of an organization's data falls outside its coverage.

When an organization uses customer-owned storage under EFS, the automated layer still runs. Anthropic's systems write the organization's Sealed Safety Data into its bucket, then read that data back to perform the monitoring.